**Git credential helpers and HTTPS marketplace clones**

A user's git credential helper stays enabled when Claude Code clones a private plugin marketplace over HTTPS, but it is forbidden from prompting. Askpass programs, such as one named in `GIT_ASKPASS`, are not run at all. A credential that the helper has already stored works, while one it would have to request fails. For GitHub, these two commands in order store a credential:

```bash
gh auth login
gh auth setup-git
```